Part I of the end-to-end 4D workflow exercise in Claude Academy's AI Fluency for K-12 Educators course is called "Choose your task." The educator picks a substantive, real task, due in the next week or two, that AI might genuinely help with. In their own notes they record what "done" looks like, which parts AI can help with, and which stay theirs. Before starting, they confirm that any student, staff, or personnel data has been stripped and that an appropriate tool has been picked. The 4D name refers to Delegation, Description, Discernment, and Diligence.